**Remove RBAC Group Member (Claude API)**

Remove RBAC Group Member, an organization endpoint of the Claude API, removes a User from an RBAC Group. It uses the HTTP DELETE method and takes two path parameters: `rbac_group_id` for the group and `user_id` for the User being removed.

```
DELETE /v1/organizations/rbac_groups/{rbac_group_id}/members/{user_id}
```

The endpoint has a limit: membership of groups provisioned by an identity provider (source type `"scim"`) cannot be modified via the API.